A marketing manager who codes occasionally has installed a hosting plugin in Claude Code and goes looking for a cheat sheet of commands, expecting to study it before he can publish anything.

The Hostinger Connector plugin has no commands to memorize. He describes what he wants, and Claude picks the right tool or deployment skill. The plugin's marketplace listing suggests four prompts to try:

- "deploy my static site to Hostinger"
- "deploy this Next.js app to example.com"
- "create an A record pointing example.com to 1.2.3.4"
- "show VPS metrics for the last 24 hours"

The first two publish a site or an app, the third edits a DNS record for a domain, and the fourth reads monitoring data from a VPS, a virtual private server.